**Troubleshooting: questions from a security review of EFS storage on Amazon S3**

These entries cover customer-owned storage for Enterprise Frontier Safeguards (EFS, beta), where a setup file from the Claude Console creates a bucket, a KMS key and IAM roles in your AWS account.

**"Test setup passed, so our policy exception is complete."** That conclusion goes too far. **Test setup**, the Console's check of your setup, doesn't try the `review` role at all. A pass is no evidence that your AWS organization policy exception admits Anthropic's roles whose names start with `anthropic-review-broker-`. Inspect the exception directly.

**"Test setup fails with our narrow exception."** Allowing `sts:AssumeRole` and `sts:SetSourceIdentity` for Anthropic's broker roles is expected to suffice, yet the passes Anthropic has observed all used the account-wide exception.

**"The roles have `kms:Decrypt`. Can they use our other keys?"** The roles' KMS permissions cover only the key that the setup file creates for this bucket. Even on that key, `kms:Decrypt` and `kms:GenerateDataKey` are bound by `kms:ViaService` to Amazon S3 in the bucket's region, so a role can't encrypt or decrypt through its own call to AWS KMS.

**"We deleted a Safety Case file, but a version is still there."** This is expected. A deleted file persists as an earlier version for as many days as `ReviewExpiryDays`, the expiry setting in the setup file, specifies. A summary's earlier version persists for 3 days at most. Delete all versions to remove the file immediately.